**Q: Quickest way to install the current `ant` CLI? I have a Mac and an Ubuntu box.**

One curl command covers both machines. The install script for Anthropic's `ant` CLI works on macOS, Linux and Windows Subsystem for Linux (WSL):

```bash
curl -fsSL https://platform.claude.com/install/ant.sh | sh
```

On the Mac you have a second option if you prefer a package manager. Homebrew installs the CLI on macOS from Anthropic's tap:

```bash
brew install anthropics/tap/ant
```

Either method gives you the latest version. That matters if you plan to sign in with the `org:admin` scope to manage a Claude Console organization, because that sign-in requires the latest `ant` CLI.